To spare the next person a repeated hunt, a nonconformance report (NCR) whose requirement cannot be found should record everything that was checked. A sample statement names the drawing revisions, the internal specification and the customer flow-down searched, notes that the drawing calls surface finish on two other features but not this one, and offers two possibilities: the characteristic is uncontrolled there, or the requirement lives somewhere unseen. The NCR then stays blocked until someone confirms which. Anthropic's Claude for Manufacturing plugin gives Claude this instruction and sample in its ncr-writeup skill.